**Q: If I already use tool search in my Claude agent, would adding prompt caching or context editing be redundant?**

No, because each one solves a different part of the problem. On Claude Platform, tool search, programmatic tool calling, prompt caching and context editing can be used together.

Consider a long-running agent that combines three of them. Tool search loads fewer tool definitions into context. Prompt caching amortizes the cost of the definitions that remain, spreading it over many requests. Context editing trims stale results, meaning old `tool_result` blocks, as the conversation grows.

Programmatic tool calling covers yet another part: it runs a chain of tool calls as one script in Anthropic's code execution sandbox, which cuts the number of roundtrips.